A seller who wants to optimize several Etsy listings, one section of a shop or the entire shop can have titles, tags and descriptions improved together, with a preview and an approval step before anything goes to Etsy. In SEO Optimize Listing for Etsy, a plugin in the Claude marketplace, this work belongs to the optimize-many-listings skill.